Priya, a startup founder, briefs an agent on a 12-second single-shot ad and adds, "I want Sora 2 for the audio quality." Two models could do the job, and she does not want the decision made behind her back.

The UGC video pipeline in the QuickDesign skill tells the agent not to pick silently when more than one model is viable for a request. Instead, the agent uses the `AskUserQuestion` tool to surface the tradeoff, listing `seedance-2.0-r2v` (Seedance 2.0 reference-to-video, the pipeline's default) first and marking it `(Recommended)`.

One model is kept off that list. The agent does not offer `seedance-2.0-i2v` as a default-tier alternative and surfaces it only if the user named it themselves. Priya did not, so she would not see it. The exact pattern is in `../references/confirmation-rules.md#use-askuserquestion-for-structured-choice-gates`.